Before rolling anything out, Tomás wants to try the Claude apps gateway on his laptop against a test identity provider running on the same machine. He sets the issuer to `http://localhost:8081`, and the gateway rejects it. His first guess is that the plain `http://` scheme is to blame.

The scheme is not the cause, because the gateway accepts an `http://` value for `oidc.issuer` in `gateway.yaml`. The rejection comes from the gateway's SSRF (server-side request forgery) guard, which refuses a loopback issuer unless `CLAUDE_GATEWAY_ALLOW_LOOPBACK=1` is set in the gateway's own environment. Tomás starts it this way:

```bash
CLAUDE_GATEWAY_ALLOW_LOOPBACK=1 claude gateway --config /path/to/gateway.yaml
```

When the deployment moves to production, the issuer should use HTTPS, even though `http://` would still be accepted.